**`/doctor prompt-audit` isn't available for me in Claude Code. What's missing?**

Check two things. First, your version: `/doctor prompt-audit`, which has Claude review instruction files like CLAUDE.md for outdated or conflicting content, requires Claude Code v2.1.283 or later.

Second, whether the bundled `/claude-api` skill is enabled. The audit runs through that skill, so it can't be used while the skill is off. There are two ways the skill gets turned off: in `skillOverrides`, or with `disableBundledSkills`. If either one disables `/claude-api`, the audit remains unavailable until the skill is turned back on.